A school secretary is restructuring the term's shared folders and wants to know whether Claude can both rearrange files and show her what has happened to them. The school's documents are in Voltn, a European file sharing and collaboration platform. The listing for the Voltn connector for Claude names the tools it provides, and those for organizing content and tracking activity include:

```
create_folder
create_upload_link
copy
move
rename
file_activity
folder_activity
list_versions
```

The list has no tool for removing content, which matches the listing's statement that the connector never deletes files or folders. For her task, the listing describes creating folders, renaming, moving and copying files, and viewing the full activity of a file or folder and its version history.